Five targets define where a set of DevExtreme skills for Claude applies: jQuery, Vue, React, Angular and ASP.NET Core Controls. A developer using DevExtreme with any one of them falls within that coverage, for topics such as DataGrid, Scheduler, Form and Theming. These skills belong to Dx Devextreme, a Claude marketplace plugin whose maker is DevExpress.